Lucía, a junior frontend developer at a travel agency, has tried generating her morning update with Claude once or twice. She still scrambles on busy days, and her team posts updates in Slack.

The `/standup` skill in Anthropic's Engineering plugin (knowledge-work-plugins repository) offers three tips that fit her case:

1. **Run it every morning.** The stated aim is to build a habit and never scramble for standup notes.
2. **Add context.** After Claude generates the update, the user adds any nuance about blockers or priorities.
3. **Share format.** The user can ask Claude to format the update for Slack, email, or the team's standup tool.

Lucía now types `/standup` when she sits down, adds a line explaining which of her blockers matters most, and asks Claude to format the result for Slack.